A crossword publisher has a clue-checking tool built on the Messages API and a newer puzzle-editing agent on Managed Agents. A Python developer maintaining both wonders which piece of software keeps the back-and-forth with Claude going in each one.

The answer depends on the API. With the Messages API, the SDK's tool runner handles the agentic loop: it runs tools when Claude calls them, handles the request/response cycle and manages conversation state.

```python
client = anthropic.Anthropic()
# check_clue is defined with the @beta_tool decorator
runner = client.beta.messages.tool_runner(
    model="claude-opus-5-6",
    max_tokens=1024,
    tools=[check_clue],
    messages=[{"role": "user", "content": "Check the clue for 12 across."}],
)
print(runner.until_done())
```

With Managed Agents, the loop belongs to the session. The session tool runner, found in the Python, TypeScript and Go SDKs, has the narrower task of executing tools for the session's custom tool calls. Both forms are in beta, and the Managed Agents form is listed for the Claude API and Claude Platform on AWS.